**Briefing: Microsoft 365, ERP and BI tools in the finance plugin**

*Subject.* The finance plugin is part of Anthropic's knowledge-work-plugins repository on GitHub. It supports month-end close, journal entry preparation, account reconciliation, financial statement generation, variance analysis and SOX audit support. This briefing covers four of its connector categories: email, office suite, ERP / accounting and analytics / BI.

*Design principle.* According to the plugin's CONNECTORS.md, plugins are tool-agnostic, meaning that workflows name kinds of tool (data warehouse, chat, project tracker and so on) and not particular products. Each category has a placeholder that begins with `~~` and stands for the tool the user connects.

*Where one product covers two categories.* Microsoft 365 is the included server for `~~email`, and it is also the included server for `~~office suite`. No other options are listed for either category.

*Accounting systems.* The ERP / accounting category, written `~~erp`, has no included server because there are no supported MCP servers for it yet. NetSuite, SAP, QuickBooks and Xero are named as other options.

*Reporting tools.* Analytics / BI, written `~~analytics`, is in the same position. With no supported MCP servers yet, the plugin includes none, and Tableau, Looker and Power BI appear as other options.

*What this means in practice.* A company that uses Microsoft 365, NetSuite and Power BI finds an included server for its email and office suite, while its accounting system and its BI tool are listed only as options. The plugin does not provide financial, tax or audit advice, and qualified financial professionals should review its outputs before use in financial reporting, regulatory filings or audit documentation.